`SearchPlugins`, `SearchSkills`, `SuggestPluginInstall`, and `SuggestSkills` are Claude Code tools for discovering claude.ai plugins and skills. `SearchPlugins` searches your claude.ai plugin catalog, and `SearchSkills` searches claude.ai skills. `SuggestPluginInstall` displays a card of suggested plugins you can add, while `SuggestSkills` displays a card of claude.ai skills you can add. All four share the availability of `ListPlugins`: they need a cloud session or the desktop app, and third-party providers do not offer them.